The `note-writer` worker of the `market-researcher` managed-agent template, in Anthropic's anthropics/financial-services repository, produces the agent's output files. It writes a `.docx` document at `./out/primer-<sector>.docx`, where `<sector>` stands for the sector being researched. If slides are requested, it also produces a `.pptx` file; the slide file depends on that request, while the `.docx` does not.